**Q: We keep opening three tickets for the same problem. How is Claude supposed to spot repeats when it uses the customer-support plugin?**

Before creating a new ticket or routing one, the ticket-triage skill in Anthropic's customer-support plugin has Claude run four duplicate checks:

1. **By symptom:** look for tickets with similar error messages or descriptions.
2. **By customer:** see whether this customer already has an open ticket for the same issue.
3. **By product area:** look for recent tickets in the same feature area.
4. **Against known issues:** compare the report with documented known issues.

The skill places this duplicate detection ahead of the routing decision in its workflow.